The Prefect plugin for Claude, which connects to Prefect Cloud, lists 15 tools in its marketplace entry: `docs_get_release_notes`, `docs_search_prefect`, `get_automations`, `get_dashboard`, `get_deployments`, `get_flow_run_logs`, `get_flow_runs`, `get_flows`, `get_identity`, `get_object_schema`, `get_task_runs`, `get_work_pools`, `list_authorized_workspaces`, `orientation` and `read_events`. The listing describes these hosted tools as read-only.